**Server-managed settings diagnostics in Claude Code**

Diagnostics for server-managed settings shipped in Claude Code 2.1.248 on August 27, 2026. They had two parts. A warning appeared at startup when the settings failed to load. In addition, `/doctor` and `/status` each showed a line that explained a load failure, or explained why the settings weren't fetched, such as the use of Bedrock, Vertex, a third-party provider, or a custom `ANTHROPIC_BASE_URL`.